**"Keep both": two Operations pages in Claude for Manufacturing**

A plant running the Claude for Manufacturing plugin's morning-plant-pulse skill keeps two Operations pages. The first is the Operations Command Center dashboard, a single page per site that is updated in place and retains its trend panel. The second arrives once for each production day as its own HTML file, stored beside the figures. That daily file never advises saving over the dashboard, and its footer states, "The full Operations page is separate; keep both." It is called the short Operations page, and its filename pattern is `operations-short-<site>-<day>.html`.